**Ending the link between a Slack workspace and a Claude organization**

Revoking a workspace's Claude Tag pairing irreversibly deletes that workspace's Claude data, and the admin must type the workspace's name to confirm. The action starts from the **Connected workspaces** list on the **General** tab at **Claude's access > Channels > Slack**, or, while **Enable Claude Tag in Slack** is off, from the same list under **Claude Tag in Slack** in Claude Tag admin settings. The button on the workspace's row and the final confirmation button are both labeled **Disconnect**.